Months of finished experiments clutter Noor's list of saved Claude Code conversations. As an ML engineer, she sometimes revisits an old one, so she wants them out of sight yet reachable.

Archiving hides a session from the Claude Code session picker, the list that opens with `/resume` or `claude --resume`. She highlights a session and presses `Ctrl+E`, which archives or unarchives it. `Ctrl+S` shows or hides archived sessions, so restoring one means pressing `Ctrl+S`, highlighting it and pressing `Ctrl+E`. Each shortcut is available only if the picker's keyboard hints show it, as `ctrl+e` and `ctrl+s` respectively.

Archiving doesn't preserve a session indefinitely: Claude Code still deletes its transcript under the retention sweep rules. With feature-flag fetching on, `claude --continue` skips a session archived from the picker until she brings it back or sends it a message.